# User consent for bootstrap-delivered settings in Claude Desktop

A bootstrap server is an HTTPS endpoint, hosted by an organization, that returns each user's Claude Desktop configuration as JSON. Some values in that JSON reach deep into the device: they point at local commands or credential files, change where the user signs in, or change where requests are sent. Claude Desktop can hold such values until the user approves them, and it does so by default when `bootstrapUrl` was read from a local configuration file or from user-scope registry policy.

Values of this kind include `inferenceCredentialHelper` and its related keys, `inferenceVertexCredentialsFile`, the AWS profile keys, the inference base URL keys, and any connector or marketplace entry that names a local command or helper.

The first time a response carries one of them, the app opens a dialog titled **Apply settings from your organization?** with every pending value listed. The hold covers the entire response, so harmless keys wait along with sensitive ones. **Allow** records the approval and applies everything. **Quit**, the Esc key, and closing the dialog all exit the app, and the question returns the next time the app opens.

An approval attaches to the value that was delivered, not to the key in general. A server that later changes an approved value causes the dialog to appear again. Entries in `managedMcpServers` and `allowedPluginMarketplaces` are handled as bundles: a single approval covers the executable-related fields of one entry together.

The consent step belongs to the bootstrap channel alone. When device management delivers the same keys, such as `inferenceCredentialHelper`, Claude Desktop applies them with no prompt.